First-time HIPAA enablement in a Claude Enterprise organization applies the unified HIPAA configuration and brings every change of the move from the chat-only HIPAA configuration, plus more. All connectors, built-in integrations, desktop extensions, and network egress turn off, and some default connectors are removed. Cloud sessions, Remote Control, and cloud scheduled tasks turn off even if they were on. Only unified Claude (chat and Cowork in one experience) can stay on, with code execution, if members could already use it. Computer use, feedback, ratings and surveys, sharing chats outside the organization, and some other features become unavailable.